**Briefing: targeting changes in the ad-manager skill**

Targeting decides who is shown an ad. The Change Playbook in the ad-manager skill of Anthropic's small-business plugin treats a targeting change as riskier than a budget change. Its effect is not obvious, and in practice it cannot be reversed instantly, because the audience data resets.

Three targeting changes are listed as worth making. The first is narrowing geography to the area that the owner actually services. Money spent on people 90 minutes outside the service radius is pure waste, and the playbook calls this the single most common fixable leak in local accounts. The second is excluding existing customers from acquisition campaigns. The third is widening an exhausted audience when frequency, the average number of times a person sees the ad, is above 4; a broader audience beats a new creative on a burnt one.

Stacking narrow interest filters is listed as not worth doing. The playbook's reasons are that cost per result rises with small audiences and that hand-built layers usually lose to the ad platform's own targeting.

A sample approval block shows how Claude would put a geography change to the owner:

```
Change:      Narrow "Emergency Repair" geography from 50 miles to 25 miles
Costs today: USD 860 a month, 7 leads, USD 123 each
After:       Same USD 860 budget, spent on a tighter area
Net:         No spend change. Roughly 30% of impressions were outside the
             service area, so expect cost per lead to fall. Volume may dip
             for a week while it re-learns.
Reversible:  Yes, but the audience learning restarts
Proceed?
```

The Reversible line carries the caveat that undoing the change restarts the audience learning.